**Design note: where the controls sit for a script-running agent on Claude Managed Agents**

*Context.* We are building an agent on Claude Managed Agents (beta) that runs scripts through its `bash` tool in a cloud sandbox. The sandbox is configured by an environment, which we expect to adjust often.

*What the agent starts with.* A cloud sandbox already contains common language runtimes, databases and command-line tools, so the agent has working tooling from its first command.

*What open access would mean.* If the environment used `unrestricted` networking, `bash` could send any request. Posting data, submitting forms, calling APIs and running scripts that modify external sites would all be possible, and on certain sites a plain URL fetch changes data. Those actions would be taken on our behalf. The agent could violate a site's terms of service, or create accounts and records there.

*What we will not rely on.* We do not count model behavior as a security control. The agent can do things on outside sites that we never asked for, for instance retrying by a different route when a site blocks its request.

*Decision.* Limits come from two mechanisms: the environment's network settings and the tools' permission policies, which decide whether a call needs approval. We use `limited` networking and name each host explicitly:

```json
{
  "type": "limited",
  "allowed_hosts": ["api.example.com"],
  "allow_package_managers": true
}
```

*Record keeping.* Since the host list is one of our controls, we need to know which list applied to which run. The platform does not version environments, so we keep our own history of every change. That history tells us the configuration each session used.